**Glossary of Security posture identifiers**

These terms belong to Security posture, the claude.ai page that compares an organization's Claude settings with Anthropic's recommended controls, and to the Compliance API that reads it. An attestation is a person's recorded statement of how the organization stands on a control.

**`id` and `display_name`.** The results endpoint uses these two fields to identify each control that it lists. Not every control is listed, and some attestations are left out too, so the response can disagree with the page and with the Activity Feed.

**`rating`.** This endpoint field holds a control's result: `passed`, `failed`, `not_attested`, or `descriptive`.

**`review_date`.** This is an attestation's end date. The attestation is no longer in effect once the date arrives, and it ends earlier if someone clears or changes it.

**`current_value`.** This is what the control is currently set to. On an automatic control (rated by a check) or an information-only control (reported, not rated), an attestation ends when this value changes.

**`accepted_risk`.** This attestation value says that the control is not in place and the organization accepts the risk. It has one extra ending: on some automatic controls it stops being in effect when the check passes.

**`attested_by`.** Where the endpoint returns it, this field contains the user ID of the person who attested, even for attestations that predate your access. A key reads it with `read:org_audit`, or with `read:compliance_org_data` and `read:compliance_user_data` together. The ID is personal data, so the people who attest should be told before you collect it.